**Breezy HR MCP: tools for retrieving candidate data**

Breezy HR MCP, a Claude marketplace plugin that connects Claude to Breezy Hire, lists eleven tools for retrieving candidate data:

- `get_candidate`
- `get_candidate_assessments`
- `get_candidate_background_checks`
- `get_candidate_conversation`
- `get_candidate_custom_attributes`
- `get_candidate_custom_fields`
- `get_candidate_documents`
- `get_candidate_meta`
- `get_candidate_questionnaires`
- `get_candidate_resume`
- `get_candidate_stream`

Each name starts with `get_candidate`, and ten of them add a suffix that identifies a particular kind of candidate data.